**Where can I run Claude Security plugin scans, and whose usage do they count against?**

There are three places to run a scan with the Claude Security plugin for Claude Code:

- **In a Claude Code session**, using whichever models you have access to in Claude Code.
- **From your shell**, with the `claude-security` command.
- **In GitHub Actions**, by adding the plugin's job so that it scans pull requests.

The accounting depends on where the scan runs. Session scans and shell scans count toward your own usage. A GitHub Actions scan counts toward the account that owns the job's model credential.